Samuel, a program manager at a logistics company, has a 25-task tracker that Claude made in Claude.ai. It works well for his team, but the vice presidents want a single page before Thursday's review and will not read spreadsheet rows.

Claude can turn task tracker data into a one-page status report for leadership, so Samuel does not need to write the executive summary by hand. He continues the conversation in which the tracker was created and lists what the page must contain:

```
Using the task tracker data, create a one-page status report for leadership. Include: overall progress percentage, number of blockers, which workstreams are at risk, and top 3 items that need executive attention.
```

The request sets the length at one page, names leadership as the audience, and specifies four items, from the overall progress percentage to the top 3 matters needing executive attention.